**Credentials in Organization settings > Claude Tag**

Organization settings > Claude Tag (https://claude.ai/admin-settings/claude-tag) is where you save credentials in a bundle. Anthropic stores these credentials. If your sessions use a self-hosted Agent Proxy, the proxy running in your network, a static secret saved in a bundle goes to the proxy when a request needs it. Bearer tokens, passwords, and AWS secret access keys are examples of static secrets that are handled this way.